**Relaxed syntax for structured flags such as `--agent`**

`--agent` on `ant beta:sessions create` is a structured flag, one whose value is an object. The `ant` CLI for the Claude API accepts such values as strict JSON or in a relaxed YAML-like syntax, where keys are unquoted and quotes around strings are optional. Scalar fields need no special syntax because they map directly to flags, as `--environment-id` and `--title` do. Sessions are a beta resource.

```bash
ant beta:sessions create \
  --agent '{type: agent, id: agent_011CYm1BLqPXpQRk5khsSXrs, version: 1}' \
  --environment-id env_01595EKxaaTTGwwY3kyXdtbs \
  --title "CLI docs test session"
```